**It runs after swapping in a newer model. Am I finished?** I rewrote a `client.completions.create()` call as `client.messages.create()` for the `anthropic` Python SDK 1.x, but the prompt text is untouched from years ago.

Not quite. On the model itself, the rule for a Text Completions port is to keep the one you had if it is still served, and to switch to `claude-opus-5-6` if it was retired (as `claude-2.x` and `claude-instant-*` are) so that the code runs:

```python
message = client.messages.create(
    model="claude-opus-5-6",
    max_tokens=256,
    messages=[{"role": "user", "content": "Why is the sky blue?"}],
)
```

That swap only gets the call working. A prompt written in the completions era should then be audited and validated against the new model. Flag the model change prominently for whoever reviews the upgrade.